`/ship` is the Claude Code command that can commit your work, push your branch, and open a pull request for you. You open the pull request yourself when you want a draft, when it comes from a fork, when you want your repository's pull request template, or when `/ship` doesn't push for you. Commit on a branch other than the default branch, then push from your shell:

```shell
git push -u origin <branch>
```

Open the pull request on your code host. Then type `/ship` at the Claude Code prompt, or `/steward` if Claude has already reviewed the change.